**`user.message`: the kickoff that carries no rubric**

`user.message` is one of two events that can kick off a session (a single agent run) in Claude Managed Agents. It suits a conversational session, such as a chat surface or one that a person steers along the way. It also suits an agent that answers a stream of questions or requests. The third fit is a run that changes records in an outside system, tickets for example, instead of producing an artifact. The other kickoff, `user.define_outcome` with a rubric, is the default for one deliverable, and only one kickoff is used per session.